**Our Windows path rule allows `%LOCALAPPDATA%\Programs\ClaudeScience`. That's the whole Claude Science app, so one rule should cover it, right?**

One rule isn't enough. That path is only the program folder of the now-closed Claude Science desktop app. The app also unpacks components that it runs, for example the app window engine and the sandbox launcher, and it places those under the data folder. A path-based allow-list on Windows therefore has to include two locations: the program folder you already listed and the data folder. The default data folder on Windows is `%USERPROFILE%\.claude-science\`.